**Value and default of `allowMobileSimulatorToolsOutsideSandbox`**

`allowMobileSimulatorToolsOutsideSandbox` is a Boolean managed setting for the Claude desktop app, and only the Boolean `true` takes effect. In `managed-settings.json`:

```json
{
  "allowMobileSimulatorToolsOutsideSandbox": true
}
```

Builds and apps that Claude starts with its iOS Simulator tools then run outside the sandbox. The key is unset by default, so those tools can be off where managed settings require the sandbox. It requires Claude Desktop v5.1231.0 or later, and the Claude Code terminal CLI ignores it.